**How is a raw HTTP request to Claude on Bedrock authenticated?**

*I have an access key, a secret and a session token exported in my shell. How do they go into curl?*

Have curl sign the request with AWS SigV4. The key and secret go in `-u`, and the session token travels in the `x-amz-security-token` header. This call reaches Claude's US regional endpoint on Amazon Bedrock's `bedrock-runtime`:

```bash
curl https://bedrock-runtime.us-west-2.amazonaws.com/model/us.anthropic.claude-opus-5-6/invoke \
  --aws-sigv4 "aws:amz:us-west-2:bedrock" \
  -u "$AWS_ACCESS_KEY_ID:$AWS_SECRET_ACCESS_KEY" \
  -H "x-amz-security-token: $AWS_SESSION_TOKEN" \
  -H "content-type: application/json" \
  -d '{
    "anthropic_version": "bedrock-2023-05-31",
    "max_tokens": 1024,
    "messages": [{"role": "user", "content": "Name three prime numbers."}]
  }'
```

The model ID sits in the URL path, and its `us.` prefix selects US routing. The region `us-west-2`, which that prefix covers, appears in both the hostname and the signing string. The JSON body carries `anthropic_version`, `max_tokens` and `messages`.